A Claude Tag launch that stops short of finishing needs a second click on the **Launch Claude Tag** button during setup. Claude Tag isn't turned on in Slack until that step completes, so the retry matters. The message that signals this unfinished launch reads "Couldn't turn on personal connectors in channels. Try again."